The new Claude documentation platform, hosted at platform.claude.com/docs, launched on November 19, 2025. It put Anthropic's developer documentation side by side with the Claude Console in order to provide a unified developer experience. The site that had held the documentation until then, docs.claude.com, was set to redirect visitors to the new location.